**Could someone show me a curl command for fetching Compliance Settings?**

*New to the Claude API here. I have my key in an environment variable and just want something to paste into a terminal to see our compliance settings.*

This request calls Get Compliance Settings, which is listed with the beta organization endpoints:

```bash
curl https://api.anthropic.com/v1/organizations/compliance_settings \
    -H 'anthropic-version: 2026-10-21' \
    -H "Authorization: Bearer $ANTHROPIC_API_KEY"
```

The URL has no identifier because each organization has exactly one Compliance Settings resource. Your key goes in the `Authorization` header as a bearer token, read here from `ANTHROPIC_API_KEY`, and the optional `anthropic-version` header is set to `2026-10-21`. In the response, `state.type` is `"enabled"` or `"disabled"`, telling you whether the Compliance API is enabled for your organization.